**Am I right that the mcp-builder skill's SDK v2 example server refuses to start if its API key is missing?**

Yes. The example server for v2 of the MCP TypeScript SDK, in Anthropic's mcp-builder skill, reads the key for its upstream service from the environment variable `EXAMPLE_API_KEY` at startup. If the variable is missing, it logs a message with `console.error` and ends the process with `process.exit(1)`.

```typescript
const API_KEY = process.env.EXAMPLE_API_KEY;

if (!API_KEY) {
  console.error("EXAMPLE_API_KEY environment variable is required");
  process.exit(1);
}
```

When the key is present, each upstream request carries it in an `Authorization: Bearer` header:

```typescript
headers: { Authorization: `Bearer ${API_KEY}`, Accept: "application/json" }
```